Hana, a support lead, marked the tools on her own ticketing connector as **Needs approval**. Later she asked Claude in a Slack thread to look up open tickets for one customer, allowed the task, and saw Claude run the lookup with no further question. She assumed the setting had been ignored.

It worked as designed. In a Claude Tag channel thread, when a member has set a tool on a personal connector (a connector on their own claude.ai account) to **Needs approval**, Claude uses that tool without asking whenever it helps with what the member asked for. The safeguard is auto mode, which stops actions that look risky or uninvited, such as creating a ticket Hana never requested. Her lookup matched her request, so it went ahead. Auto mode in Cowork treats **Needs approval** the same way.